`ANTHROPIC_API_KEY` is the environment variable that the Skills Cookbook in anthropics/claude-cookbooks requires in its `.env` file:

```bash
ANTHROPIC_API_KEY=your-api-key-here
```

A second variable, `ANTHROPIC_BASE_URL`, is optional. The guide skills/CLAUDE.md lists it for advanced examples, to be set if using a proxy, and shows it with this value:

```bash
ANTHROPIC_BASE_URL=https://api.anthropic.com  # If using proxy
```